# Decision Guide: Which Check to Give Claude for a Coding Task

Claude Academy's AI-native SDLC playbook asks that Claude always have some way to verify its work. The right form of check depends on the task and on when the check should run.

**You are fixing a bug: use a failing test, written first.** Have Claude reproduce the bug as a test, run that test, and confirm that it fails for the reason you expect. Commit it. Only after the commit do you ask Claude to make the test pass without editing it, with a hook that blocks edits to test files enforcing the restriction. The order matters because a test that existed before the fix, and that the agent couldn't rewrite, is proof the bug is gone.

**You are building a user interface: use a visual check.** Hand Claude the mock of the intended design and a browser or screenshot tool, then let it iterate. Each round consists of implementing, taking a screenshot, comparing, and adjusting. Expect two or three rounds, with a better result after each one.

**You want checking to continue while the work is in progress: use the feedback loop.** Both cases above are forms of it. The feedback loop runs through the entire task and repeats as many times as the work requires.

**You want a final verdict free of the session's assumptions: consider a verifier subagent.** A verifier subagent is one way to package the final check. It runs in a fresh context window once the session believes the work is done, which keeps the assumptions that produced the code from coloring the verdict. It should not be confused with the feedback loop, since it covers the end of the task while the loop covers all of it.